Yuki is a data engineer building a warehouse table for her company's Claude token usage. She wants one column per kind of token and needs the full list, spelled exactly, so that none is dropped.

In the Claude platform's beta organization Analytics API, the `BetaAnalyticsTokenType` type has five values:

```
"cache_creation.ephemeral_1h_input_tokens"
"cache_creation.ephemeral_5m_input_tokens"
"cache_read_input_tokens"
"output_tokens"
"uncached_input_tokens"
```

Five columns cover them all. Two values begin with the prefix `cache_creation.` and differ only in `1h` versus `5m`, so Yuki keeps them as separate columns and preserves the dot when she matches strings. The other three have no dot: `cache_read_input_tokens`, `uncached_input_tokens` and `output_tokens`. Four of the five names end in `input_tokens`, and `output_tokens` is the only one that does not.